When a creator's photo shows a crystal in her mouth and the video segment needs it gone, the change is significant, yet the first attempt should remain an in-place edit of the avatar image. Claude would send `nano-banana-2` a prompt such as:

```
Edit @Image1: change her mouth to closed and relaxed (no crystal).
```

Only a refusal by the model to honor that edit justifies moving up to compose-style, where a new image is rendered from the references instead. The QuickDesign skill in the anthropics/claude-plugins-community repository sets this order for state changes in UGC (user-generated content) avatars.